**I expected `budget_reached`, but my Claude Managed Agents session shows `idle` with `requires_action` and its workflow runs aren't moving. Could the budget still be the cause?**

Yes. At the budget every open workflow run pauses (dynamic workflows, beta), and the session reports `idle` with `budget_reached`, or with `requires_action` if a tool call is also waiting.

Raising or removing the budget resumes the runs it paused, with two exceptions. Runs that an interrupt also paused don't resume this way. After fixing the budget, send a `user.message` asking the agent to continue them, and answer any waiting calls first. And when the session's usage includes a model with no list price, only removing the budget works. If you raise it, the amount is in cents: `"500"` is $5.